Finding the attack paths that matter in code and fixing them first is the job claimed in the Claude Marketplace listing for Rubrik Code Guardian. For security and engineering teams that need vulnerabilities found, prioritized, and fixed, another listing offers Claude-powered agents from Checkmarx. Securing the software supply chain, with a trusted source for open source made for engineers and AI agents, is what a third listing attributes to Chainguard.